**Reference card: the work stop call in every SDK**

`POST /v1/environments/{environment_id}/work/{work_id}/stop` asks a self-hosted Claude Managed Agents worker to shut down one session. The feature is in beta (header `managed-agents-2026-04-01`).

*Method names*

| Client | Call |
| --- | --- |
| Python, TypeScript, Ruby | `client.beta.environments.work.stop()` |
| Go, C# | `client.Beta.Environments.Work.Stop()` |
| Java, Rust | `client.beta().environments().work().stop()` |
| PHP | `$client->beta->environments->work->stop()` |
| CLI | `ant beta:environments:work stop` |

*Force option (`force: true`)*

| Client | Spelling |
| --- | --- |
| Python | `force=True` |
| C# | `Force = true` |
| Java, Rust | `.force(true)` |
| Go | `BetaSelfHostedWorkStopRequest: anthropic.BetaSelfHostedWorkStopRequestParam{Force: anthropic.Bool(true)}` |
| CLI | `--force` |

*What force changes.* The work item, which is the queue entry for the session, is recorded as `stopped` immediately, with no wait for the worker to confirm. Tool execution is unaffected: the worker discovers the stop on its next heartbeat whether or not you forced it, so a tool call in progress runs just as long.

*What you need first.* The call targets a work item ID. Operations tooling runs away from the worker host, and nothing there fills in `ANTHROPIC_WORK_ID` for you. Find the ID through the List Work Items endpoint, then set the variable yourself. Authenticate that lookup with the environment key:

```
Authorization: Bearer $ANTHROPIC_ENVIRONMENT_KEY
```

An organization API key is rejected by List Work Items, even though the stop endpoint accepts one.